**Q: My manager thinks using Claude to write instructions for Claude is circular and that engineers should author our Agent Skills alone. What's the counterargument?**

The most effective process for developing an Agent Skill involves Claude itself, and two abilities explain why. Claude models can write effective instructions for agents, and they can identify what information an agent needs. An Agent Skill supplies an agent with instructions and information through its `SKILL.md` file, so both abilities apply directly to authoring one. The engineers still have a role, since they provide the domain expertise. In practice, one instance (Claude A) helps them design and refine the instructions, while another instance with the Skill loaded (Claude B) tests those instructions on real tasks.